When `claude mcp remove` in Claude Code responds `MCP server "<name>" is provided by your organization (managed settings) and cannot be removed locally.`, the target is a remote MCP server that an administrator supplies to everyone in addition to their own. Such servers are listed in `managedMcpServers`. Administrators deliver that key through the HKLM registry, an MDM profile, `managed-settings.json`, a gateway policy or server-managed settings; anywhere other than these managed sources it has no effect.